An events agency has three small tools, built in different years: a seating planner on Claude Sonnet 4, a speaker-bio writer on Claude Sonnet 4.5 and an agenda drafter on Claude Sonnet 4.6. The developer wants one model for all of them without changing the rates in the budget.

The three models carry identical prices per million tokens (MTok): $3 base input, $15 output, $3.75 for writes to the 5-minute prompt cache, $6 for writes to the 1-hour prompt cache, and $0.30 for cache hits and refreshes.

Availability is what differs. Claude Sonnet 4.5 is retired except on Amazon Bedrock (bedrock-runtime). Claude Sonnet 4 is retired except on Claude Models on Google Cloud (Google managed). Claude Sonnet 4.6 has no retired label, so it fits the consolidation. On those two partner-operated clouds the provider sends the invoice and publishes its own official pricing.